**Why would faster AI-driven exploitation be a bigger deal for a company running AI agents than for anyone else?**

Anthropic's guide "Zero Trust for AI agents" says the speed-up matters twice for any organization deploying agents. The first reason is shared with everything else the organization runs: the infrastructure that the agents run on is exposed to AI-accelerated offense like the rest of its estate. The second reason is specific to agents, which introduce autonomy to interpret goals, select tools, and execute multi-step operations. An organization with agents therefore has to consider both faster attacks on the underlying systems and the autonomy of the agents themselves. On the second point, the guide adds that traditional access controls won't prevent agents from misusing legitimate permissions.